**Q: Just checking: prices and stock levels aren't something the catalog-listings skill in anthropics/commerce-agents edits, are they?**

That's right, they are not. The catalog-listings skill, which handles listing content for the merchant agent in Anthropic's repository, says that price and stock values belong to the pricing and inventory flows. It states this among its rules for bulk fixes, together with a second limit concerning protected fields. A protected field, such as a compliance note or a tax category, is described as one that the guardrail holds back. The skill's own work is content such as titles, descriptions, attributes and categorization.